A legal-research tool trims old search results out of earlier turns to keep requests small. Its team is upgrading to Claude Fable 5.2 and hopes for a period in which problems from that trimming are only logged, giving them time to fix it later.

Claude Fable 5.2 has no such mode. Trimming old tool results edits earlier messages, which fails the preserved-thinking check: each replayed `thinking` block must match the `system` prompt, `tools` and messages that produced it. On Claude Fable 5.2, Claude Mythos 5.2 and the 5.6 models, that check is enforced for every account, with no record-only mode. On Claude Mythos 5.1 it is enforced by default.

Where the API enforces the check, the default result of a mismatch is a 400 error. The team should make the history append-only, changing nothing already sent, as part of the upgrade.